Not every departure from a folder is guaranteed to be logged as a move in the Claude Compliance API. If an artifact drops out of its folder because it was deleted, because an account was erased, or through some other event, a move record might be missing. Placing an artifact in a folder, taking it out or shifting it between folders is recorded whoever does it, shared folder or not, as `claude_artifact_moved` in `GET /v1/compliance/activities`.